A senior postdoc preparing to start his own lab has mixed concerns: what to work on next, how to steer his present project, and how to explain his plans to others. He wants to know which guidance applies to each.

For strategic questions, the scientific-problem-selection skill has Claude draw on the modules most appropriate to the question. The skill is in the bio-research plugin of Anthropic's anthropics/knowledge-work-plugins repository, and it groups its nine modules this way. Skills 1-4 serve future project planning: ideation, risk, optimization and parameters. Skills 5-7 serve current project navigation: decision trees, adversity and inversion. Skill 8 covers communication and synthesis. Skill 9 covers comprehensive workflow orchestration.

His next project calls for Skills 1-4, his present one for Skills 5-7, and explaining the plan for Skill 8. Claude's follow-up question about current or future setting draws out that distinction.